# Choosing an Entra ID sign-in flow for Microsoft Foundry in Claude Desktop on 3P

When users of Claude Desktop on 3P (Claude Desktop with a third-party inference provider) sign in to Microsoft Foundry with their Entra ID accounts, the key `inferenceFoundryAuthFlow` selects one of three flows. The key is an enum, appears as **Entra ID sign-in flow**, and has existed since version 1.19367.0. Leaving it unset gives the device-code flow.

| Value | How sign-in runs | What the Entra ID app registration needs |
| - | - | - |
| `device-code` | A code to enter at microsoft.com/devicelogin | **Allow public client flows** enabled |
| `browser` | The system browser | `http://127.0.0.1/callback` under **Mobile and desktop applications** |
| `broker` | The OS identity broker | The broker's redirect URIs added |

Three questions lead to a value.

**Do Conditional Access policies require a compliant or managed device, or token protection?** Choose `broker`, which can satisfy device and token-protection policies. It relies on Web Account Manager on Windows and Company Portal on macOS. It does not work on Linux, so it is not an option for Linux devices.

**Does Conditional Access block device-code sign-in, or is Allow public client flows disabled on the registration?** Choose `browser`. Policies that block device-code sign-in do not affect this flow, and it works with **Allow public client flows** turned off.

**Does neither situation apply?** The default `device-code` flow is available as long as **Allow public client flows** is enabled. The app displays a short code, and the user enters it at microsoft.com/devicelogin.